**Decision guide: which Update Workspace request fits your platform**

The beta Update Workspace operation is reachable on three platforms. Every example request sends `Content-Type: application/json` and `anthropic-version: 2026-10-21` and uses the same JSON body. The URL and the authentication differ.

*You use the Claude API directly.* Call `api.anthropic.com` with your key as a bearer token:

```bash
curl https://api.anthropic.com/v1/organizations/workspaces/$WORKSPACE_ID \
    -H 'Content-Type: application/json' \
    -H 'anthropic-version: 2026-10-21' \
    -H "Authorization: Bearer $ANTHROPIC_API_KEY" \
    -d '{"display_color": "#6C5BB9", "name": "Workspace Name", "tags": {"env": "prod", "team": "platform"}}'
```

*You use Claude Platform on AWS.* The URL includes the Region: `https://aws-external-anthropic.$AWS_REGION.api.aws/v1/organizations/workspaces/$WORKSPACE_ID`. Requests are signed with AWS Signature Version 4 (SigV4), which curl handles through `--aws-sigv4 "aws:amz:$AWS_REGION:aws-external-anthropic"` and `--user "$AWS_ACCESS_KEY_ID:$AWS_SECRET_ACCESS_KEY"`. The example adds two headers, `x-amz-security-token: $AWS_SESSION_TOKEN` and `anthropic-workspace-id: $ANTHROPIC_AWS_WORKSPACE_ID`.

*You use Google Cloud (Anthropic managed).* The familiar path sits at the end of a project-scoped URL: `https://claude.googleapis.com/v1/projects/$ANTHROPIC_GOOGLE_CLOUD_PROJECT/locations/global/claudeOrganization/invoke/v1/organizations/workspaces/$WORKSPACE_ID`. The example obtains its token from the gcloud tool, with the header `Authorization: Bearer $(gcloud auth application-default print-access-token)`.

One caution applies whichever request you choose. The full example bodies also set `external_key_id` (an `ekey_` ID that selects a customer-managed encryption key configuration) and `user_profile_id` (a `uprof_` ID). Once a Workspace has either value, it cannot be replaced or removed, so include those fields only when you intend a permanent attachment.